The Local Storage folder stays as it is when an IT administrator restores the earlier Claude for M365 store on Windows after a Microsoft 365 update. The administrator leaves the current folder in place and does not copy the earlier one over it. Local storage is a single database for the whole browser profile, so the earlier folder contains more than the add-in's settings: it also holds the earlier sign-in, if there was one, and the data of every other address that uses the profile.